**Exercises with solutions: headers on EFS storage requests**

These exercises concern Admin API requests that set up customer-owned storage on Google Cloud Storage for Enterprise Frontier Safeguards (EFS), which is in beta. An *External Storage* is Anthropic's record of your bucket, as distinct from the bucket itself.

**Exercise 1.** An administrator sends an External Storage request with the `ant` CLI. Which headers must they add by hand?

*Solution.* None of the three. The CLI supplies the credential and `anthropic-version` on all requests, and on External Storage requests it adds `anthropic-beta: efs-2026-10-01` too. The Anthropic SDKs do likewise.

**Exercise 2.** The same administrator now detaches the storage from a workspace with the CLI. What changes?

*Solution.* Detaching, like attaching, is a workspace request that sets `inference_data_privacy`. The CLI still handles the credential and the version, but it doesn't add the beta header here. The command needs this flag:

```bash
--beta efs-2026-10-01
```

**Exercise 3.** Both operations are rewritten in cURL. How many headers does each call spell out?

*Solution.* Three in each case: authorization, `anthropic-version`, and `anthropic-beta`. cURL adds none of them for you, so the split between External Storage requests and workspace requests makes no difference to what you write.

**Exercise 4.** Write the cURL argument that presents the credential.

*Solution.* The credential is an access token with the `org:admin` scope, read from `$ANTHROPIC_AUTH_TOKEN` and sent as a bearer token:

```bash
-H "authorization: Bearer $ANTHROPIC_AUTH_TOKEN"
```